**If I leave `metrics` out of `_state.json`, does the hillclimb report break?**

*Hand-writing the state file for eval hill-climbing on my Claude app. Lazy by nature.*

It doesn't break. Only the split ids are mandatory: `train_ids` for the cases you iterate on and `test_ids` for the ones that give the final score.

```json
{ "train_ids": ["case_01", "case_02"],
  "test_ids": ["case_03"] }
```

Without `metrics`, the report infers them from the data, using the union of the grade keys. Add `metrics` or `perf_fields` (performance columns such as `cost_usd` or `latency_s`) when you want to override what it would infer.

One convention to know once `best` appears in the file: `best.round` is 0-indexed, with 0 meaning the baseline and 1 the first round of changes.